**Q: Setting a spend limit returned 403. I figured the status code was all I'd get. How do I tell the causes apart?**

The response body carries more detail than the status. For the Claude API's beta Set Spend Limit method (`POST /v1/organizations/spend_limits`), read the value of `error.details.error_code`. Two codes are specific to this method, and both arrive with HTTP status 403:

- `sandbox_egress_restricted`
- `spend_limits_admin_api_writes_not_enabled`

Since the status is identical for both, branch on the code in your error handling. Keep a fallback path as well, because this method, like any other in the Claude API, can also return the general HTTP errors.